A teaching assistant wants to simplify a quiz she found through Claude for a small reading group. She has no budget and is unsure whether she is allowed to change the material or needs to credit anyone.

If the quiz is Oak content reached through the Oak National Academy connector for Claude, the connector's listing answers both questions. Every Oak resource is free to use and adapt for pupils, so she can rework it at no cost. Oak content is licensed under the Open Government Licence v3.0 and requires attribution to Oak, so her adapted version needs to credit Oak National Academy.

She should also read the simplified quiz through before using it. The listing notes that Claude's outputs are AI-generated and not endorsed by Oak, and asks users to check that what they create is right for their pupils and context.